Screening requests and replies is a guardrail that keeps the limits of a non-promptable Claude offering working. A non-promptable offering is one with limits that the product enforces. The screen uses a lightweight model to check traffic in both directions: what end customers send and what Claude returns. Anything outside the task is declined. Anthropic's guidance titled "Mitigate jailbreaks and prompt injections" shows how to check what end customers send.